**Sizing `max_list_cost` for a budget-paused session**

`max_list_cost`, when reset on a Claude Managed Agents (beta) session paused at its budget, should be calculated from the reported `usage.list_cost` and placed one cent or more above it. The previous cap is a poor starting point, since consumption usually lands a fraction past it. The extra cent matters because the reported value is rounded and can fall a fraction short of the exact consumed cost, which is what the update check compares against. Amounts are whole US cents written as strings.